A florist asks Claude for four Instagram posts showing her spring bouquets. Canva reports that the job finished, and she wonders why Claude doesn't show her the designs right away.

The canva-creator skill in Anthropic's small-business plugin (in the knowledge-work-plugins repository) tells Claude not to present designs on this signal alone:

```
Job status: success ✓
result.design.id: present ✓
→ Present to owner
```

An autofill job, where Canva fills a template's fields with supplied values, can succeed and still render stock landscape graphics. So the skill has Claude export each design to a permanent PNG via `POST /exports` (or the `export-design` MCP tool) and look at it. Claude confirms the image contains real assets, not Canva's default landscape, gray rectangles or lorem-ipsum text, and presents it to the florist only after that check passes.